Ask your org is a project in Claude Desktop on 3P in which Claude answers questions about the user's organization. The answers come from the connectors that the user has on, so the connectors a given person has enabled are what Claude draws on there. It works as in the claude.ai project that carries the same name.